**Q: Claude's repo picker tells me to authorize SSO. Where do I do that?**

The step happens on GitHub. For an organization that requires single sign-on (SSO), authorize the Claude app like this:

1. Go to github.com/settings/applications and open the **Claude** entry.
2. Find the **Organization access** section.
3. Click "Grant" next to the relevant GitHub organization.

You may see "Request" where "Grant" would be. That label means you don't have permission to authorize the app yourself. In that case, a GitHub organization admin must approve your request from the organization's OAuth application policy settings. Until the app is authorized, GitHub hides that organization's private repositories from you in Claude.